A materials planner has seen merge reports that end with a single line saying how many rows did not match. That number never tells her what to fix, and she worries equally about a tool that quietly fixes things on its own.

The data-consolidate skill in Anthropic's Claude for Manufacturing plugin treats unmatched records differently. When it joins a plant's exports and connector data, every key that fails to match, such as a part number or a lot, is classified into one of eight mismatch classes. For each mismatch the skill proposes the correction rather than reporting a count. It applies nothing without a yes, so each proposed fix waits for the planner's approval.

This follows a rule stated for the whole plugin: every skill that would change something pauses first, and nothing is applied, sent or written to the plant's systems without the user's say-so.